**Q: Does a Claude Enterprise plugin have to include a skill, or can I ship one that only has an MCP server? And can two teams both call theirs `helper`?**

A skill isn't required. In the Claude Enterprise Plugins API, a plugin is a package that extends Claude for your organization's members, and it holds any combination of six component types: skills, commands, agents, hooks, MCP servers and CLIs. One plugin might carry only an MCP server, while another bundles a skill, two commands and a hook.

On naming, a plugin's name is unique within its marketplace, which is the container the plugin lives in. Two plugins named `helper` therefore can't share one marketplace. The Plugins API is available to Claude Enterprise organizations only, not to Claude Console organizations or those with HIPAA readiness enabled.